**Which signal should an inventory service wait for?**

A backend that runs stock checks on Claude's behalf has to be wired to match the Claude Platform product behind it. If an agent in Managed Agents makes the calls, the service watches for an event, and that event is named `agent.custom_tool_use`; it applies to tools declared on the agent with `type` `"custom"`. With the Messages API, the stock-check definition travels in the request under `tools`, and the service returns its answer in a `tool_result` block.